`screenshot`, `scroll`, `zoom` and `wait` are actions that Anthropic's claude-quickstarts `browser-use-demo` shares with computer use. `screenshot` captures the current viewport. `scroll` scrolls in a direction and requires scroll_direction, scroll_amount and coordinate. `zoom` takes a zoomed screenshot and requires a region given as x1, y1, x2, y2. `wait` requires a duration in seconds, from 0 to 100.